A support lead at an elevator maintenance company forwards a chat message to IT: a technician posted "some tunnel secret" in a busy channel. The company uses an MCP tunnel in Claude Enterprise to reach the MCP servers behind its service-history assistant. Before anyone can say what is at stake, they need to know which of two credentials was posted, because the dangers differ.

If it is a connect token, whoever copied it could take requests meant for the company's MCP servers. If it is a setup token, its holder can add or revoke a certificate authority (CA) on the tunnel, and that ability lasts until the token is revoked.

An Owner can tell the two apart on the tunnel's page, where tokens appear under **Connect tokens** or **Setup tokens** with a partial **Token** value. The Owner starts there immediately.